**`coworkEgressAllowedHosts` in Claude Desktop 3P**

`coworkEgressAllowedHosts` is the earlier name of `allowedEgressHosts`, the host list that also limits the built-in browser in Claude Desktop on third-party (3P). Administrators use the earlier name in two situations: on a Claude apps gateway, and before Claude Desktop 19.28495.0. An earlier version of the app ignores the newer name, and as a result doesn't limit the browser to the listed hosts.

```json
{
  "builtinBrowserEnabled": true,
  "coworkEgressAllowedHosts": ["docs.example.com"]
}
```